**Q: I've always sized `max_tokens` to the visible answer. Does that habit still work with the newer always-thinking Claude models?**

It leaves too little room, because thinking draws on the same allowance. For Claude Fable 5.2 and Claude Mythos 5.2, `max_tokens` is a hard limit on total output, meaning thinking plus response text, and it should be set large when effort is `high` or above. Claude Opus 5.6 counts thinking toward the limit too, and does so even when the thinking content isn't returned to you. The field name varies by SDK: `maxTokens` in Java and PHP, `MaxTokens` in C# and Go. Size the limit for the reasoning as well as the answer.